Tomás inherits a pile of unfinished work each Monday and cannot tell which tasks are new, which are old, or who owns them. The Open items section of the `oncall-handoff` report template, from Anthropic's claude-tag-oncall plugin, gives each item one line, most urgent first, in this shape:

```
<item> — <next step, imperative> — <who, plain-text name/team> — <thread link>
```

The link points to the Slack thread where the item was handled, plus the incident channel when one exists. Items brought over from an earlier report are marked *(carried, still open)* or *(carried, dormant — unchanged since `<date>`)*, which shows Tomás what has stalled. When there is no previous report, those markers are omitted and no meta lines are added about it.